**The poller and the sandbox: one container per session**

A self-hosted environment in Claude Managed Agents moves tool execution onto your infrastructure, where a worker long-polls Anthropic's queue for work items. Claiming work and executing it can be split across two processes. On the host, `ant beta:worker poll --on-work <script>` calls your script once for each work item, and that script can start a fresh container for the session. The poller handles SIGTERM and SIGINT by draining in-flight work and then exiting cleanly.

What runs inside the container depends on memory stores, which Anthropic stores and copies into the sandbox for a session.

| Session | Container entrypoint |
|---|---|
| No memory store | `ant beta:worker run --workdir <dir>` |
| Memory store attached | SDK worker, `EnvironmentWorker.handle_item()` |

The second row exists because the `ant` CLI worker never mounts memory stores. The failure is quiet: the session runs, the agent finds nothing at `/mnt/memory/<store-name>/`, and no changes sync back. Keeping the CLI poller on the host while the SDK worker runs in the sandbox combines the two. `handle_item()` (`handleItem()` in TypeScript, `HandleItem()` in Go) services one already-claimed item, and inside an `--on-work` container it needs no arguments because it reads its IDs from environment variables.

Memory stores also set conditions on the machine. `/mnt/memory` must be writable, and the host must be Linux or macOS. The worker opens memory files with `O_NOFOLLOW`, which requires POSIX and rules out Windows.